**Q: Need a summary of money collected in GoHighLevel last month. Which skill in Invoices & Payments for GoHighLevel?**

Use `review-payments`. This skill shows the money that came in through GoHighLevel in a period, such as the month you have in mind. Alongside that, it shows refunds, failed payments and the biggest customers, and it reports the state of subscriptions. Its description says to use it when someone asks how much did we get or collect. The skill is one of eight in the MakeBox plugin Invoices & Payments for GoHighLevel, which is listed in the Claude plugin marketplace.